**We set up a three-way split for our eval. When does the held-back slice get used, and on which variants?**

Run it at the end, once the hill-climbing loop on your Claude-powered app has finished. The three-way split is optional, and its distinguishing piece is a held-back test slice saved for that final step.

Only two versions get run on it: the baseline you started from and the winner. The intermediate variants from other rounds are left out. Comparing those two scores gives the test-score delta, baseline versus winner, which is the headline result of the run. This differs from a plain train/test split, where both test numbers are already available from the per-round runs.